The tres-ledger-link skill in the TRES Finance plugin for Claude Code names seven boolean filters for ledger URLs: `showSpam`, `missingFiat`, `failedTransactions`, `nonTaxableType`, `missingCostBasis`, `internalTransactions` and `ignoreFee`. Each one is included only when its value is `true`. Claude is told never to emit `=false` for these filters, because `false` is already the default.

```
?showSpam=true&missingFiat=true
```